A Claude connector, which links Claude to a tool such as iManage or Docusign, works through the user's own account in that tool. Claude therefore has the same access as the person who is using it. Approvals depend on the user's permission setting: under that setting, Claude may ask for approval before taking an action such as sending a document for signature.